Letting a user pick several values from a fixed list during an MCP (Model Context Protocol) elicitation, where a client collects the user's answer for a server, needed its own schema. Arbitrary arrays and objects are unsupported in elicitation so that clients can present choices easily. A multiple-selection enumeration was judged simple to implement despite that restriction. The proposal that added multi-select enum schemas on this reasoning is SEP-1330, created 2025-08-11 on the Standards Track and now Final. It records the design as accepted, without later protocol changes, so authoritative requirements come from the current specification and its changelog.